# Troubleshooting `claude://` Links in Claude Desktop

These entries cover deep links, the `claude://` URLs that open a specific place in Claude Desktop on macOS, Windows, and Linux.

## "Does Claude Desktop have to be open before I click?"

No. The operating system hands a `claude://` URL to Claude Desktop, and on all three platforms it launches the app first when it isn't running. The app then reads the URL's path and query parameters to navigate.

## "I want to check a link outside my own tool."

Open a link from the command line. In Terminal on macOS:

```
open "claude://claude.ai/new?q=Hello"
```

In Command Prompt on Windows:

```
start "" "claude://claude.ai/new?q=Hello"
```

In a terminal on Linux:

```
xdg-open "claude://claude.ai/new?q=Hello"
```

Each command should open a new chat with "Hello" in the prompt field.

## "My link shows recent chats or the projects list, not the item I wanted."

That fallback appears when the ID is missing or invalid. The formats are `claude://claude.ai/chat/{conversation-id}` and `claude://claude.ai/project/{project-id}`. Open the chat or project in Claude, copy the UUID from the end of its URL, and place it in the link.

## "I keep getting a folder confirmation for a folder I already trusted."

This is expected. A folder passed through `claude://code/new` (Claude Code) or `claude://cowork/new` (Claude Cowork) is treated as untrusted, and Claude Desktop always displays a confirmation dialog before adopting it as the working directory, whatever trust the folder was given earlier.